The parser in a price comparison service assumes that every Claude response opens with text. It crashes on a response that begins with search results, even though the matching search call is nowhere in that response.

The call was in the previous response. In the Claude Messages API, when Claude calls a server tool such as web search in parallel with a client tool (one that your code runs), the server tool waits. Once you send the client `tool_result` blocks, the API adds them to Claude's unfinished turn, runs the waiting server tool and continues.

For a server tool that Claude called directly, the next response's `content` starts with that tool's result block, for example `web_search_tool_result`. Its `tool_use_id` field holds the `id` of the earlier `server_tool_use` block. The parser should check each block's `type`, including the first one, before reading it as text.